Before hookify generates rule files, the user makes three decisions: which detected behaviors become rules, whether each one gets "Just warn" or "Block operation", and what patterns trigger it. The behavior choice allows several selections from a maximum of 4 options under the header "Create Rules", and the detected patterns can be refined or extended. These questions, asked with AskUserQuestion, are how the hookify plugin's `/hookify` command presents its findings.